A 400 `invalid_request_error` greets the first test of a freight tracking agent on `claude-opus-5-5`. The developer wanted dispatchers to read the agent's running commentary without its reasoning, so she set thinking `display: "updates"` and changed nothing else.

The value is right, but the Claude API accepts it only with the beta header `thinking-display-updates-2026-08-18`. Lacking the beta, `"updates"` produces the same 400 error as an unknown `display` value, which makes it look like a typo.

Once both are sent, every `thinking` block that has text is a progress update, one of the short notes Claude Opus 5.5 writes between tool calls. The filter in Python, over the response JSON, is brief:

```python
for block in response["content"]:
    if block["type"] == "thinking" and block["thinking"]:
        print(block["thinking"])
```